**Pull requests, issues and logs**

Pull requests and issues are never the place to share an API key or token, and a workflow variable that might hold a key is something to keep out of the logs. The first rule is worded as "Never share", while the logging rule is worded as "Avoid". They are items 5 and 6 in the "Best Practices for Authentication" list of the setup guide for the Claude Code Action, kept in the anthropics/claude-code-action repository.